Your organization on Claude Platform on AWS is where user profiles for that platform get created. A user profile represents one end customer, and its ID attributes requests to that customer. Calls that create profiles go to the Claude Platform on AWS base URL and authenticate the way that platform does. The principal making those calls must be granted the user profile IAM actions. Profiles created in this organization work with no prior linking step. That exemption covers only profiles this organization created, so a profile made by a different organization is a separate case.